An afternoon was blocked out for OpenSSL work at a small comic-book subscription service. The developer had seen a long checklist of certificate extensions and key sizes for connecting his MCP server to Claude Platform and expected to satisfy each item by hand.

He can cancel the afternoon. For MCP tunnels on Claude Platform (research preview), those certificate requirements apply only when certificates are issued through your own PKI. The setup component, the `setup` binary inside the `mcp-proxy` image, generates compliant ones automatically:

- an ECDSA P-256 CA valid for 5 years;
- an RSA 4096-bit server certificate with a wildcard Subject Alternative Name (SAN), valid for 90 days.

Under Compose, `docker compose run --rm setup init` (with its API URL, output and federation settings supplied) generates both and registers the CA. The server certificate expires far sooner than the CA, and `setup renew-cert` issues a new one signed by the stored CA.